**Q: Claude Code's `/plugin` screen shows a policy error for one plugin, but I never blocked it. What's going on?**

Claude Code may simply be unable to find that plugin's marketplace, the catalog it installs from. While any `strictKnownMarketplaces` allowlist is set, or the `blockedMarketplaces` blocklist names any source other than `skills-dir`, a plugin whose marketplace can't be found doesn't load. In that situation `/plugin` shows the policy error rather than a not-found error, so the message can point you in the wrong direction.

The common cause is a stale `enabledPlugins` entry that refers to a marketplace nobody registered. Check that entry first. An allowlist doesn't register marketplaces; registering one on each machine is the job of `extraKnownMarketplaces`.